To forecast revenue 5-10 years ahead, an analyst can multiply units sold by price per unit (bottom-up), work from market size, or TAM, through market share to revenue (top-down), or mix several drivers (hybrid). Five considerations inform the forecast: macroeconomic factors; the product pipeline and new market opportunities; competitive dynamics and how market share evolves; industry growth rates and market trends; and management guidance alongside historical growth. This guidance forms the revenue step of the DCF method in `valuation-methodologies.md`, from the initiating-coverage skill in Anthropic's financial-services repository.